**A department head only cares about `CC-4410`. Right now I download everything and throw most of it away. Better way?**

Let the API do the narrowing. Take your existing Usage and Cost Analytics API request and add a project tag filter, and you receive only the rows for that one code. A project tag is the label on a claude.ai project, with a key such as `cost_code` and a value such as `CC-4410`. If someone later asks about a single claude.ai project instead, a project filter does the equivalent job. Filtering doesn't extend the date range: the filtered request can span up to 31 days, just as the unfiltered one can. Grouping by project or project tag is in beta and requires a Claude Enterprise organization with access to project tags.